A librarian who automates catalogue lookups wants only the outer layout of a vendor's page, without every nested row. While reviewing a request, she also wonders whether a value of zero levels would be accepted.

The setting she needs is `depth` on the `read_page` tool, part of the browser toolset in the Claude Platform's beta Messages API. `read_page` returns the page as a structured accessibility tree, and `depth` sets the maximum depth of that tree. It is an optional number. Left out, it defaults to 15, and its minimum is 1, so zero falls outside the allowed range. A shallow read for her overview would use a small value:

```json
{ "depth": 3 }
```

A smaller `depth` is also one way to narrow a read that exceeds the tool's 50,000-character output cap.